**`memory_handler.handle` in the Claude Cookbook agent loop**

`memory_handler.handle(call["input"])` is how the Claude Cookbook's context engineering agent loop (Python) executes memory tool calls. The application does this work itself. When Claude's response contains a `tool_use` block named `memory` and a handler was supplied, the block's input goes to the handler. Whatever the handler returns is sent back to Claude as a `tool_result`, the same way as output from any other tool.

```python
if call["name"] == "memory" and memory_handler is not None:
    result = memory_handler.handle(call["input"])
else:
    result = execute_research_tool(call["name"], call["input"], notes)
tool_results.append({
    "type": "tool_result",
    "tool_use_id": call["id"],
    "content": result,
})
```